**Q: AADSTS70043 and AADSTS53003 on Claude's Microsoft 365 connector: meaning and fix?**

Both come from Microsoft Entra Conditional Access. `AADSTS70043` means a sign-in frequency policy blocked the request. `AADSTS53003` means a policy set to block access did, and the Conditional Access tab of the failed non-interactive sign-in entry tells you which one.

For a sign-in frequency policy, or a blocking policy based on location, Anthropic recommends excluding its IP ranges from the policy, because the connector's server-side requests come from those ranges. Weigh the scope first: the exclusion lifts that policy for all Microsoft 365 connector activity of all your members. Don't apply it to a device compliance policy, where it would turn the device check off for the connector.